**Anatomy of a Python vision call**

`anthropic.Anthropic().messages.create` in the Python SDK takes the same three arguments for an image question as for a text one: `model`, `max_tokens` and `messages`. What changes is the user message's `content`, which becomes a list of blocks instead of a plain string. This Claude Messages API call to `claude-opus-5-6` puts an image block first and a text block second:

```python
import anthropic

image_url = "https://platform.claude.com/docs/images/vision-example.jpg"
message = anthropic.Anthropic().messages.create(
    model="claude-opus-5-6",
    max_tokens=1024,
    messages=[{"role": "user", "content": [
        {"type": "image", "source": {"type": "url", "url": image_url}},
        {"type": "text", "text": "What is in the above image?"},
    ]}],
)
print(message)
```